A code-review tool's backend team already has a client written for the C2SP tlog-tiles standard, which fetches blocks of hashes and does its own proof arithmetic. One engineer wonders whether pointing it at the organization's Access Transparency record means writing an adapter for a custom URL scheme or JSON format.

The transparency log (beta) addresses tiles exactly as tlog-tiles does. Those blocks are hash tiles, the unit from which such clients compute proofs themselves, and the Compliance API serves them here:

`GET /v1/compliance/transparency_log/tile/{level}/{index}`

The body is `application/octet-stream`, holding concatenated 32-byte SHA-256 hashes. The `{level}` and `{index}` path grammar matches the standard, large trees use the `x001/234` index form, and a tile that is not yet full takes the `.p/{width}` suffix. Requests use the same key and scope as the Activity Feed.